**The same body fails live and passes in a batch**

A Claude Opus 5.6 request with edited history gets the "bound to a different conversation" 400 when sent directly, yet the identical payload isn't failed as an item in the Message Batches API. The defaults differ: batches discard thinking blocks that fail the history-editing check or, for some models, can let them through. A batch without failures therefore doesn't show that the history was left intact. Getting such items back as `errored` takes an explicit `thinking.block_binding.prefix_mismatch_behavior` of `"error"`, sent under beta `thinking-binding-controls-2026-08-01`.